Mei-Ling manages eight developers at a game studio. She would like AI to extend what she can get done, but she worries about a point where her messages stop sounding like her and her calls stop being her own.

That boundary is a stated theme of "AI as an Engineering Leadership Multiplier", a claude.com webinar dated Oct 8, 2026, featuring Sudheer Anne of Stripe. The session explores practical ways to use AI as a leadership multiplier "without outsourcing judgment, accountability, or the human work of leadership." Its listed topics include applying AI while keeping the parts of leadership that still require four things: human judgment, accountability, trust, and authentic communication. The session is part of the Guest Lecture: Leadership in Engineering series, where the views are the speakers' own, not Anthropic's.